Two columns sit in Ben's results table, and his manager wants one number per test case. Ben is evaluating a Claude code-generation prompt in Python. One column comes from a model grader, which judges whether the response addresses the task accurately. The other comes from a code grader, which gives 10 when the output parses and 0 when it does not.

A simple way to merge them is to average both scores inside `run_test_case`, the function that handles a single test case:

```python
model_grade = grade_by_model(test_case, output)
model_score = model_grade["score"]
syntax_score = grade_syntax(output, test_case)

score = (model_score + syntax_score) / 2
```

Here `grade_by_model` is the model grader, and its result holds the number under `"score"`. `grade_syntax` is the code grader, which applies the JSON, Python, or regex validator that matches the test case. The resulting `score` is the single figure Ben reports.